**Moving our Compliance API client to Claude Models on Google Cloud (Anthropic managed). Does the auth code carry over?**

Not if it sends an API key. On Claude Models on Google Cloud (Anthropic managed), Compliance API requests use the platform's credentials instead of a key. The same rule applies on Claude Platform on AWS.

The symptom is easy to misread. When a request does not carry a credential that the Compliance API accepts, the usual response is 404 with type `not_found_error` and the bare message `Not found`, exactly as for a path that does not exist. If you see that body on either platform, switch to the platform's credentials. The advice to send an `sk-ant-api01-` or `sk-ant-admin01-` key in `x-api-key` is for key-based access.